**Giving every team member the same monthly cap**

An admin who wants everyone on a team to have an identical monthly cap can enter the amount once and have all members inherit it. The figure applies to each person separately, which differs from a pooled budget, where the group shares a single monthly amount. In Claude Enterprise this per-user setting is the group spend limit, the recommended starting point and the most scalable option for mid-to-large organizations.